Agent teams are coordinated teams in which Claude, as the team lead, assigns tasks to teammates from a shared task list. They are available in the Claude Code CLI and not in Claude Desktop. For multi-agent work inside one session, Desktop runs dynamic workflows. Claude in Desktop can also message and manage your other sessions directly.